# Pre-launch checklist: prompt caching for a Claude API agent

Work through these items before an agent that resends a long prompt on every turn goes to production on the Claude Platform. Prompt caching stores the start of a request (the prefix) so that later requests read it at a small fraction of the input price. A cache breakpoint marks where a cached portion ends.

**1. Caching is on.** Either of two routes takes little work. Automatic caching places the breakpoints itself. Otherwise, open the project in Claude Code and give its bundled Claude API skill one prompt:

```text
/claude-api add prompt caching to this integration
```

**2. The breakpoints have been reviewed.** If the skill edited the code, read where it put them. For comparison, on the code that Anthropic used for its caching measurements, the skill set three explicit breakpoints: one on the system block and one on each of the two latest user turns.

**3. Nothing volatile sits ahead of the stable prefix.** Search the prompt-building code for timestamps, queue positions and similar per-request values. One such value in front of the stable prefix makes every request a full cache write. Size offers no protection: when Anthropic placed a status line of 25 tokens at the front of the system prompt, each request wrote the entire conversation. The cache read survived once that line moved to the end of the newest user turn.

**4. There is a check for later changes.** Whenever a change that invalidates the cache ships, someone confirms that cache reads have held steady. If reads have fallen, cache diagnostics identifies the point at which the prefix diverged.